**Q: I've been hitting a Claude API connection error, so I switched on my VPN to get around whatever is blocking me. That should help, right?**

No, do the opposite. When you troubleshoot a Claude API connection error, make sure you are not using a VPN when running the request. A VPN is itself one of the potential causes of this error, alongside your firewall and your network, so leaving it on keeps a possible culprit in place. Disconnect from the VPN and run the request without it. If you suspect that something is blocking you, deal with the block directly: check for firewall rules or network restrictions that stop the connection to the Claude API endpoint, and configure your firewall or network settings to allow it.